A building-services contractor has years of invoices in her accounting software but has never worked out which kind of client is worth chasing. She wants more of the good ones and isn't sure how to define them.

Anthropic's Small Business plugin handles this through its lead-finder skill, which tells Claude to derive the ideal-customer profile from the owner's own customer data and then ask whether it matches. The skill's example runs like this:

```
Claude: [reads 340 customers from QuickBooks, ranks by value, compares quartiles]
        "Your best customers are commercial property managers with 3 to 15
        buildings inside 25 miles, who came by referral. Your worst are
        residential emergency calls from search ads. Does that match?"
Owner:  "Yes — but over 15 buildings they go to the big regional firms."
```

The contractor would play the same part as the owner here. In the skill's words, "The owner's job is to correct the profile, not to invent it."